A user with a simple deployment is asked nothing further and receives a minimal configuration, while one with a standard deployment is asked about load balancing strategy and scaling policy. A complex deployment prompts more:

```markdown
If answer is "Complex":
  - Ask about orchestration platform (Kubernetes, Docker Swarm)
  - Ask about service mesh (Istio, Linkerd, None)
  - Ask about monitoring (Prometheus, Datadog, CloudWatch)
  - Ask about logging aggregation
```

Branching like this on the answer to one initial AskUserQuestion call in a Claude Code slash command is the "Conditional Question Flow" pattern, numbered 3 in the interactive-commands reference of the plugin-dev plugin's command-development skill.